**New here. What do I actually type as the advisor's name in Claude Code? And can I use Haiku?**

You have two options for naming the advisor, the second model Claude consults during a task (a deprecated feature). The aliases `fable`, `opus` and `sonnet` each resolve to Claude Code's default version for that model family:

```
/advisor opus
```

A full model ID works too, such as `claude-opus-5-5` or `claude-haiku-5-5`:

```
/advisor claude-haiku-5-5
```

With Haiku, the version matters. Haiku 4.5 can call an advisor as the main model but can't act as one. Haiku 5.5 can advise main models ranked at or below it, on Claude Code v2.1.293 or later.